The corporate proxy at Hannah's company occasionally answers outbound requests with its own notice page. She runs the hosts that execute Claude Code tasks and is drafting a watchdog script to restart the worker whenever a check-in fails.

The worker already retries by itself. In Claude Code self-hosted environments (public beta on Team and Enterprise plans, off by default), the runner polls Anthropic for work, and polling refreshes its lease on the sessions it holds. Each poll request gets 10 seconds. If a request times out, is lost, or returns something unparseable, such as an intercepting proxy's page, the runner keeps serving its live sessions and retries after a second or two instead of waiting for the next scheduled poll.

Every further failure of those kinds doubles the gap, up to 20 seconds. The runner shortens the gap whenever the lease is close to expiring.